**Tuning API patience for an agent inside a web service**

Priya's Node service runs code analysis with the TypeScript Agent SDK (`@anthropic-ai/claude-agent-sdk`). When the API is slow, a job hangs far longer than her users will wait, and she is searching for a timeout setting.

The controls she needs are environment variables. The SDK launches the Claude Code CLI as a subprocess, and that subprocess reads variables governing API timeouts and stall detection. She hands them over through the `env` option of `query()`, writing each value as a string:

```typescript
import { query } from "@anthropic-ai/claude-agent-sdk";

const result = query({
  prompt: "Analyze this code",
  options: {
    env: {
      ...process.env,
      API_TIMEOUT_MS: "120000",
      CLAUDE_CODE_MAX_RETRIES: "2",
      CLAUDE_ASYNC_AGENT_STALL_TIMEOUT_MS: "120000",
    },
  },
});
```

With these values, each request attempt waits at most 120000 milliseconds for response headers, retries stop at two, and a subagent counts as stalled after 120000 milliseconds without a stream event.